**Can a subagent's stream tell me when it starts thinking?**

*I show a "thinking…" badge for the main agent in Claude Managed Agents by requesting `agent.thinking` previews. I'd like the same badge for subagents. Will I need a different parameter or a new parser?*

Neither. Every thread in a multiagent Claude Managed Agents (beta) session has its own event stream, and that stream takes the `event_deltas[]` query parameter with the same two values as the session-level stream: `agent.message` and `agent.thinking`. Any other value returns a 400 error.

The `event_start` and `event_delta` events have an identical shape on both kinds of stream, so your parser carries over. For `agent.thinking` you receive only an `event_start`, which signals that a thinking block began, and no deltas follow. For `agent.message` the start is followed by `event_delta` events with incremental text.